**The merchant agent's turn loop on the Messages API**

Anthropic's `commerce-agents` repository contains a merchant agent that a business's staff use to run the back office. The package `merchant_agent_runtime`, in the directory `merchant-agent/runtime-messages-api`, is that agent's turn loop on the Messages API.

The package is made of two modules. `orchestrator.py` holds the class `MerchantAgent`, with its constructor, `stream_turn` and `update_memory`. `analysis.py` holds `build_analysis_delegate` and `AnalysisRunner`, which is the loop behind the `run_analysis` tool. The repository's four example APIs are host applications built around this package (`examples/demo_common/merchant.py`).

`MerchantAgent` separates work done once from work done on every turn. It builds the static prompt and the tool array a single time. Each turn then prefetches the merchant context and memory facts, streams the model, executes tool calls concurrently through `merchant_agent.executor`, and yields events that the portal renders.

Within a turn, the model works in rounds. Tool calls are dispatched eagerly, under the name `eager_tool_dispatch`: a call executes the moment its content block closes, while the model is still writing the remainder of the round. The number of tool rounds is bounded, since after `max_tool_iterations` rounds the last round runs without tools. The reply's text is the turn's last round, and it arrives after the components and the chips.

Two details govern what the portal sees while calls are in flight. A call's `status` line is sent as the `label` of the `tool_call` event. The `ui_partial` events, which carry a component while its call streams, follow structural changes, and `eager_partial_frames` switches them to every visible change.